**Opening a URL or moving through browser history**

Loading a URL, stepping back or forward in history, and reloading are all covered by a single browser tool in the Claude beta Messages API. An address given without a protocol is accepted, and the protocol then defaults to `https://`. The tool that does this is `navigate`, part of the `browser` toolset, and its input is typed `BetaBrowserNavigateInput`.

```
name: "navigate"
toolset_name: "browser"
input: BetaBrowserNavigateInput
```